A network engineer wants a map of which outside hosts and ports the company's Claude agents call for tools, and what they send. Her current map is a hand-edited wiki table.

The Claude API's OpenTelemetry MCP client spans, one per message sent to an MCP server, carry what she needs:

- `server.address`: the host in the server's `url`.
- `server.port`: the `url`'s port, or its scheme's default port.
- `network.protocol.name` is `http`, and `network.transport` is `tcp`.
- `anthropic.mcp.server.name`: the server's `name` in the request's or agent's `mcp_servers`.
- `mcp.method.name`: the method, such as `tools/list`.
- `mcp.protocol.version`: the MCP version the API sends with the message.
- `jsonrpc.request.id`: the JSON-RPC `id`, absent on a notification.
- `gen_ai.tool.name`: only on a `tools/call` span.
- `rpc.status_code`: the JSON-RPC error's `code`, such as `-32602`, if the server returned one.